A developer at an engineering consultancy maintains an internal dashboard that displays the instructions colleagues have saved for Claude. It pulls them from the user preferences endpoint of the Compliance API. After the first week of January 2027, a few rows lack their saved instructions, and he suspects a bug in his sync job.

A Claude Platform change dated January 5, 2027 may explain the gaps. The Compliance API's user preferences endpoint now withholds some members' saved instructions. The endpoint is in beta.

The practical step is to change what the dashboard assumes. Missing instructions for a member no longer show that the member saved nothing, because they may have been withheld. He can adjust the display so that an empty row isn't labeled "none saved," and stop treating the endpoint's output as covering every member's instructions.